**Q: I've been handed plenty of workbooks where the cash flow sheet is an island with no connection to anything else. Does the datapack-builder skill handle that differently?**

It aims to. The datapack-builder skill in Anthropic's Investment Banking plugin tells Claude to link the Cash Flow Statement tab to the income statement and the balance sheet where possible. Two further instructions apply to that tab. Claude is to show the reconciliation of net income to operating cash flow, and to label clearly which lines are uses of cash (outflows) and which are sources of cash (inflows). Under the skill's font color rules, links to other sheets appear in green text, so those connections are visible in the cells.